# Worked example: serving a plugin over HTTPS to Claude Desktop on 3P

Acme IT wants to ship its `expense-policy` plugin to laptops that run Claude Desktop on 3P and have no git. The team serves its plugin marketplace, the `marketplace.json` catalog of Claude plugins, as static files. A web server, artifact repository or object store would each work, and the app fetches from it over its usual proxy and TLS path.

**Packaging.** The team zips the plugin so that the plugin and its `.claude-plugin/plugin.json` sit at the archive's root. The plugin's MCP server imports npm packages, so `node_modules` goes into the zip. Claude Desktop doesn't run `npm install` for plugins from an organization's marketplace, and the same applies to packages that hooks import.

One file in the working folder is a symbolic link, and the team swaps it for the real file. Claude Desktop 20.10192.0 or later would substitute a copy of the target if the target is in the same archive, but earlier versions would leave a text file containing only the target's path.

**Listing.** The catalog gives the archive's `url` and `sha256`:

```json
{
  "name": "acme-internal",
  "owner": { "name": "Acme IT" },
  "plugins": [
    {
      "name": "expense-policy",
      "description": "Answers questions about Acme travel and expense policy",
      "source": {
        "source": "archive",
        "url": "https://plugins.acme.example.com/claude/expense-policy-1.3.0.zip",
        "sha256": "<64-character hex SHA-256 of the zip>"
      }
    }
  ]
}
```

**Serving.** Acme publishes both the zip and `marketplace.json` from `https://plugins.acme.example.com`. The archives and the catalog must come from the same HTTPS origin, and Claude Desktop sends the marketplace credential to that origin only.